A career counselor at a community college keeps a handout on job-hunting aids for her students. For each entry she records what it does and which tools its listing names. She is now writing the entry for finding openings through Claude.

For the ZipRecruiter plugin, the Claude marketplace listing has a "Tools" heading with a single entry under it:

```
search_jobs
```

That is the only tool the listing names, so her handout records one tool, `search_jobs`. For the description column she can use what the listing says the plugin does: it searches ZipRecruiter jobs by job title or location, narrows results by salary, distance, remote or work from home, part time or full time, and date posted, and lets a user with a ZipRecruiter account apply in the chat.